A developer at a logistics company has been asked to review what Claude would be able to call if the accounting team connected it to freee. She wants exact tool names and not a general description.

The freee plugin's listing in the Claude marketplace publishes its tools by name. Six of them share the `freee_api_` prefix:

```
freee_api_get
freee_api_post
freee_api_put
freee_api_patch
freee_api_delete
freee_api_list_paths
```

After the common prefix, the names end in `get`, `post`, `put`, `patch`, `delete` and `list_paths`. These six are part of a total of 13 tools in the freee plugin for Claude; the other seven begin with `freee_` but lack the `api` part.

She records the six names in her review, along with the listing's warning that Anthropic does not control which tools developers make available and cannot verify that they won't change.